**Does Vega make you pipe all your logs into one central store before Claude can analyze them?**

No, it works the other way. The Vega platform operates directly on security data where that data already lives, with no ingestion step and no centralization. On top of that data it runs what Vega calls an agentic cyber defense loop, which has four stages: detection, triage, investigation and optimization. Claude serves as a reasoning engine behind the loop. An enterprise using Vega therefore leaves its security data in place, and the agents detect, triage, investigate and optimize against it there.